**I'm drafting an onboarding FAQ. Could you list every message Anthropic might send our Linked billing customers?**

For Linked billing (Claude Platform OAuth, beta), in which a customer's Claude organization pays for your app's usage, Anthropic emails the customer's Admin and Billing members:

- when linking completes
- when the customer unlinks your app, without naming who unlinked it
- when your back end ends the connection through the API
- at 80 percent of a spend cap and again at the cap, except for a $0 USD cap

The linking and unlinking emails link to the customer's Linked platforms page. Word the FAQ carefully, because some organizations get no emails at all and Anthropic doesn't guarantee sending or delivery.